**Q: I'm new to this. I'm building a gift recommender on the Claude API and want it classed as non-promptable. How do I stop Claude's own prose from reaching shoppers?**

Show shoppers your own data. Use structured outputs, the Claude API feature in which a schema defines what Claude returns, and have Claude give back values such as product IDs. Your code takes each ID, finds the matching item in your catalog, and displays that record.

This is one of the output-limiting guardrails for a non-promptable offering, which needs limits enforced by the product and can't rest on a system prompt alone. Watch the schema design, because an open text field in it doesn't qualify as a limit.